**Q: After my MCP server is connected to Claude Code, do I have to name the tool in my prompt every time I want it used?**

No. Once an MCP (Model Context Protocol) server is connected, Claude in Claude Code can use that server's tools automatically when your request calls for them. You describe the task in ordinary words. As an example, take a custom server that holds a document conversion tool named `document_path_to_markdown`. Asked to convert a document file to markdown, Claude Code ran `document_path_to_markdown` on `mcp_docs.docx` and returned the content as markdown. The request was for the conversion, and Claude picked the connected tool to carry it out.